For a travel-itinerary builder, an engineer adds a settings screen where staff choose one Claude model to do the work and another to give it strategic guidance. He wants to grey out combinations that won't run.

The feature underneath is the Claude API's advisor tool, in beta, where the working model is the executor and the guiding model is the advisor. The general rule sets two floors: the advisor must be at least as capable as the executor, and at least as capable as Claude Sonnet 4.6.

That rule orients him, but each executor has its own exact set of accepted advisors, so the screen should use a lookup per executor. Version numbers can mislead: a Claude Opus 5.6 executor accepts `claude-opus-5`, while a Claude Sonnet 5.5 executor refuses `claude-opus-4-8`. An invalid pair produces a `400 invalid_request_error`.